**`mcp_tool` hooks and lost connections**

`mcp_tool` hooks in Claude Code changed how they handle failure in version 2.1.353, released December 18, 2026. When the connection or session of a hook's MCP server was lost, the hook blocked the action it guards in some cases. Adding this entry to the hook lets the action go ahead:

```json
"onFailure": "continue"
```